**Q: I assumed Caylent's bottleneck before Accelerate was only the database translation work, and that scoping a cloud move was the quick part. Correct?**

No, scoping was slow as well. Database migration was the sharpest pain for Caylent, the AWS consultancy, but cloud migration assessments had a parallel problem. Before Caylent Accelerate, its Claude-based agentic delivery system, mapping application and server dependencies for a mid-sized environment consumed months of analysis, and all of that came before a single server moved.

The delay also limited how much work the firm could scope. In Anthropic's case study on the company, the Caylent team put it this way: "Human bandwidth set a hard ceiling on how many engagements we could accurately scope."